**The response contains a `wait` call and no visible words**

A developer logs a Claude Messages API response and finds a call to `wait`, the async tools call that pauses for a slow result, preceded by a block with nothing in it. Claude may well have written a sentence first. Some models can return whatever precedes a tool call as a `thinking` block, so no `text` block appears for it. The emptiness comes from a setting: on those models the block has no content while `thinking.display` is at its default.